**Which package a client credentials MCP client needs**

A developer who wants a scheduled job or CI/CD pipeline to authenticate to an MCP (Model Context Protocol) server with a client secret or a JWT private key starts by installing the official SDK for their language, since the client credentials providers are built into it. In Python, the package is named `mcp`:

```bash
pip install mcp
```

For TypeScript, the package on npm is `@modelcontextprotocol/client`:

```bash
npm install @modelcontextprotocol/client
```